An implementation consultant leaves a ninety-minute kickoff with a new client and has a train to catch. He owes the client an email, his own team needs a list of next steps, and the customer record hasn't been updated.

All three tasks fall under `meeting-follow-up`, a skill in the Endgame plugin for Claude. Its marketplace listing states that it generates source-backed follow-up after customer, prospect, renewal, implementation, partner or internal account meetings. His kickoff is an implementation meeting, one of the listed types.

The requests that the skill is meant for include a recap, a follow-up email, action items and a CRM update, CRM being the customer relationship management system. With the Endgame plugin added to Claude, he can ask for a follow-up email for the kickoff, then for the action items and a CRM update.